# A tour of the files in the OpenShell quickstart

The directory `managed-agents/self-hosted-sandboxes/openshell` in anthropics/claude-quickstarts runs each Claude Managed Agents session in an NVIDIA OpenShell sandbox. Its files divide the job as follows.

**`agents/openshell-demo.md`** defines the agent. It switches off `web_fetch` and `web_search` and pins the toolset that `ant beta:worker run` serves:

```yaml
tools: [{type: agent_toolset_20260401}]
```

**`Dockerfile`** builds the sandbox image from `debian:12-slim`. It adds `ant`, pinned at 2.0.0 through `ARG ANT_VERSION` and checked against a pinned SHA-256, along with `rg`, `git`, `curl`, `jq`, a non-root user and `/workspace`. No entrypoint is set, since OpenShell ignores one.

**`start.sh`** runs on the host. After checking that the gateway (OpenShell's local service) answers, it builds the image and execs `ant beta:worker poll --on-work on-work.sh`. The environment ID comes from `claude-lock.json` and the environment key from `.env`.

**`on-work.sh`** runs on the host once per claimed work item. It extracts the session token from the item's `secret`, creates or restarts the session's sandbox, pipes the token to the worker inside, and stops the sandbox when the worker exits. Items with no token are refused. `SANDBOX_CREATE_ARGS` passes extra flags to `openshell sandbox create`. The demo caps neither CPU, memory nor disk; `--cpu` and `--memory` cap the first two, although rootless Docker without cgroup delegation accepts both flags and enforces neither.

**`setup-skill.md`** is the walkthrough Claude Code follows. It avoids the name `skill.md` because `ant apply .` would take a directory holding that file for a skill resource. Copying it to `~/.claude/skills/openshell-sandbox/SKILL.md` loads it as a skill in any session, and it still runs from the demo directory.